Is the Slack channel set up even though the call returned an error? With the Claude Tag API (beta, Claude Enterprise only), how much you can learn depends on the status. A `503` leaves the question open, since it arrives without an error code and is silent about what was saved. A `409` is more informative: if the setup request did set the channel up, the response carries the code `slack_channel_set_up_settings_conflict`.